**Q: If I store pending MCP elicitations in a shared database, how soon should I delete them?**

There is no free answer, and MCP proposal SEP-2322 (created 2026-02-03) lists this as a drawback of shared storage. An elicitation is a request the server sends for more input during a tool call, and its stored state needs garbage collection logic. Cleaning up aggressively lowers storage costs but shortens the time users have to respond. Cleaning up less aggressively accommodates slow users but raises storage costs. The proposal adds a second operational burden: in horizontally scaled deployments, the shared layer requires distributed locking or consensus protocols. Since SEP-2322 is Final and preserved as a historical record, check the current MCP specification for authoritative requirements.